**Q: I assumed each Voyage AI specialty model got a version 4, so I wrote voyage-law-4 and voyage-finance-4 into our design doc. Right names?**

Those names are not in Voyage AI's lineup. The legal model is `voyage-law-2` and the finance model is `voyage-finance-2`. Each is optimized for retrieval and RAG (retrieval-augmented generation) in its field, and both are listed as previous generation.

Code is the specialty with a latest-generation model: `voyage-code-4`, optimized for code retrieval and agentic coding applications. Before committing to the finance or legal model, check its lifecycle status and recommended replacement on the MongoDB documentation page "Model deprecations, lifecycle states, and support." Voyage AI by MongoDB is an outside provider for Claude Platform developers, as Anthropic offers no embedding model.